**Q: Foundry deployment set to "Hosted on Anthropic". Where do the prompts go?**

To Anthropic's own infrastructure. A Claude deployment in Microsoft Foundry that uses the Hosted on Anthropic option sends prompts and completions there for inference, so conversations from Claude Desktop on 3P (third-party) that use such a deployment are processed on Anthropic's infrastructure.

The other hosting option, Hosted on Azure, runs inference in an Anthropic-operated service on Azure infrastructure instead. You select between the two when configuring the model deployment in Microsoft Foundry. Under either one, Anthropic operates the Claude models and handles conversation data as an independent processor for Microsoft.